A product manager at a market research firm asks his engineers a simple question: can software on a server join a Zoom focus group by itself, capture the sound and pictures, and do this for many sessions? He also wants to know what language the team would need to write it in.

According to the Linux guide in the Zoom plugin for Claude, the Zoom Meeting SDK for Linux is a C++ native SDK, so the engineers would work in C++. The guide says it is designed for three things. The first is headless meeting bots, which join meetings without a UI. The second is raw media access, meaning the application can capture and send audio and video streams. The third is server-side automation for scalable meeting integrations. Together these cover joining unattended, capturing media and running on servers.